A freelance illustrator had an old, rarely viewed portfolio page removed by a complaint he considers bogus. He has no wish to agree to a federal court's jurisdiction over it, but he doesn't want to give up every remedy. The takedown skill in Anthropic's claude-for-legal ip-legal plugin describes this in respond mode (`/ip-legal:takedown --respond`) as Option D: ignore the DMCA takedown, let it stand, and raise it elsewhere. It fits when the harm is small, the recipient doesn't want the federal-jurisdiction admission that comes with a counter-notice, and would rather deal with the sender separately. The content stays down. If the takedown itself was in bad faith, the recipient may have a §512(f) claim, for knowing material misrepresentation, to assert on their own schedule, though the skill warns that this is "its own fight."